**Claude Console account, API key and Billing page**

A Claude Console account and an API key from platform.claude.com are both required for calling the Claude API. The Billing page in the Claude Console is where a developer checks for credit, and that check belongs before the first API call. If the page shows no credit, the developer adds credit on the same page.